When budgeting for a long-running Claude agent, allow for requests that sample once more than the reply alone would need. That extra pass is the one in which the Messages API writes a summary of the conversation after input tokens hit the trigger. It consumes rate limit capacity and appears on the bill. The feature responsible is threshold compaction, in beta under the header `compact-2026-01-12` and switched on by the `compact_20260112` edit in `context_management`.